**Q: What order of steps does Anthropic suggest for rolling agentic coding out across a company?**

Anthropic lays out four steps in its article "How to scale agentic coding across your engineering organization":

1. Start with a focused pilot group.
2. Develop internal expertise.
3. Build the infrastructure that supports success.
4. Expand deliberately, through events like hackathons and through internal champions.

For the first step, Anthropic suggests a pilot of 20-50 developers who already use AI-assisted tools. Wider expansion comes last in the sequence, after the pilot, the expertise and the infrastructure are in place, and hackathons are given as one example of the kind of event that can carry it.